**We point the Claude Office add-in at our own Entra app with `graph_client_id`. The `extension_c2995f31…_<key>` attributes should still apply, since they live on the user?**

They won't. With a bring-your-own Entra app, the token comes from your app rather than Anthropic's, so the `extension_c2995f31…_<key>` attributes do nothing there. You have two options.

The first is to deliver the per-user config from a bootstrap endpoint. The second takes these steps for each key you need:

1. Register a directory extension on your app, named exactly as the config key.
2. Add it as an ID-token optional claim. It reaches the add-in as `extn.<key>`.
3. Put your app's ID, without hyphens, into the `extension_…_<key>` name in your Microsoft Graph commands.